The head of engineering at a logistics company wants an AI agent that can work directly in the company's code and internal systems, and she wants it running on servers the company controls. She asks whether Anthropic offers this and how she would get it.

On November 12, 2026, Anthropic announced self-hosted Claude Managed Agents in private beta. Managed Agents is a suite of composable APIs for building and deploying autonomous agents, and self-hosting is a new way to run it. Developers can build agents that work directly in their company's code and internal systems, and run those agents in their own cloud or on-premise.

To get in, her step is to contact the company's Anthropic account team and request access to the private beta. Anthropic also points readers to the docs to learn more.